The finance-minded cofounder of a craft-brewery labeling startup never writes code against Claude. She installed the `ant` CLI purely to manage the organization, signed in with `ant auth login --profile admin --admin`, and is now done. A colleague says to "switch back to your normal profile," but `ant profile list` shows nothing besides `admin`.

A profile is a stored sign-in, and the active one serves every command that names none. With no other profile to return to, she ends the session this way, so that `admin` doesn't stay active:

```bash
ant auth logout --all
```

This revokes the tokens on the server and removes every profile and credential. If she had exported `ANTHROPIC_AUTH_TOKEN` during setup, she also closes that shell or unsets the variable. People who do have another profile switch back to it instead.